Sessions, code changes, and tool usage together show how developers work with Claude Code from day to day. An organization on the Claude Platform can pull all three programmatically once an organization admin has opened the Admin keys page of the Claude Console and created a Console Admin API key, the type that begins with `sk-ant-admin01-`. That key authenticates requests to the Claude Code Analytics API. The same key cannot call the Claude Enterprise Analytics API, which is a separate API with its own key type.